**Whose policy covers data handled through a business using Claude?**

A person whose personal data passes through a business that uses Anthropic's Commercial Services should look to that business's policies for details on how the data is handled. The reason is the division of roles: when Anthropic is processing the data on the business's behalf, the business is the controller and Anthropic is the data processor. Cases where Anthropic holds the processor role fall outside Anthropic's Privacy Policy.